**Can I point Anthropic's CloudFormation or Terraform setup at a second key?**

*We deployed our Amazon S3 customer-owned storage for Enterprise Frontier Safeguards from Anthropic's Terraform file. I figured changing the encryption key would be a small edit and a re-apply. Which setting do I change?*

There's no supported one. Both Anthropic's Terraform file and its CloudFormation template configure the IAM roles for a single encryption key, and neither offers a supported way to use a different key.

The key-change procedure in Enterprise Frontier Safeguards (beta), where you delete the External Storage, update the roles and key policy, and register the bucket again, is meant for IAM roles you created with your own tooling. Be aware too that if the default key changes after activation and no workspace uses the bucket yet, Anthropic refuses the attach.